**`anthropic.NewUserMessage` with a search result and a question**

`anthropic.NewUserMessage` in the Anthropic Go SDK builds a Claude API user message from content blocks. For retrieval-augmented generation (RAG) with citations, it receives two blocks in one call: first a `search_result` block holding the retrieved text with citations enabled, then a text block holding the question.

```go
anthropic.NewUserMessage(
    anthropic.ContentBlockParamUnion{OfSearchResult: &anthropic.SearchResultBlockParam{
        Source:    "https://docs.example.com/auth",
        Title:     "Authentication",
        Content:   []anthropic.TextBlockParam{{Text: "Send the API key in the Authorization header."}},
        Citations: anthropic.CitationsConfigParam{Enabled: anthropic.Bool(true)},
    }},
    anthropic.NewTextBlock("How do I authenticate?"),
)
```